Before spending a month writing reusable task instructions for his team's AI agent, a logistics developer wants to know whether the format is tied to one platform or is meant to travel between platforms.

The format he is considering is Agent Skills. A skill packages procedural knowledge, such as instructions, scripts, templates and assets, that teaches Claude how to do something. Anthropic published Agent Skills as an open standard for cross-platform portability. It announced this in an update dated December 18, 2025, placed at the top of its article "Extending Claude's capabilities with skills and MCP servers." The update reads: "We've published Agent Skills as an open standard for cross-platform portability." For the developer, this means the format is published openly, and its stated purpose is portability across platforms.